A developer writing shell scripts for a recipe-planning app keeps getting a result from the Claude API that doesn't match what she expected. She has been guessing at what her command-line flags turned into once they left her machine, and she wants to read the real traffic.

The `ant` CLI, the command-line tool for the Claude API, has a flag for this. Adding `--debug` prints the exact HTTP request the command sends and the exact HTTP response that comes back. Both headers and body are shown, so she can compare the request body with what she meant to send and read the reply in full.

```bash
ant --debug messages create \
  --model claude-opus-5-6 \
  --max-tokens 1024 \
  --message '{role: user, content: [{type: text, text: "Plan three dinners."}]}'
```

The request and response dump goes to standard error, and API keys in it are redacted.